A migration checklist for taking a Claude project to Amazon Bedrock's `bedrock-runtime` endpoint should flag any code that submits batches, looks up models, handles administration or compliance, or pulls usage and cost figures through Claude Platform APIs. Those calls map to the Message Batches, Models, Admin, Compliance, and Usage and Cost endpoints, none of which `bedrock-runtime` supports. One more item belongs on the list because it is also unsupported: Claude Managed Agents.